A skill in a Claude plugin tells Claude when and how to do a task. It lives at `skills/<skill-name>/SKILL.md`, such as `skills/file-expense/SKILL.md`. The file opens with `name` and `description` frontmatter between `---` lines, and the instructions follow. Those instructions can call tools from the plugin's MCP connector, as `create_report` is called here, but such calls should be left out if the plugin has no connector.

```markdown
---
name: file-expense
description: File an expense report. Use when the user mentions a receipt, reimbursement, or expense, or asks to submit spending for approval.
---

To file an expense:

1. Read the amount, date, merchant, and currency from the receipt.
2. Call the expenses connector's `create_report` tool with those fields.
```